**Q: I'm writing a script for Claude Code's `UserPromptExpansion` hook. What data does it get, and can it tell an MCP prompt apart from an ordinary slash command?**

Along with the common input fields that hooks share, a `UserPromptExpansion` hook receives five more: `expansion_type`, `command_name`, `command_args`, `command_source`, and the `prompt` string. A command hook reads this JSON on stdin, and an HTTP hook gets it as the POST request body.

`expansion_type` answers your second question. Its value is `slash_command` for skills and custom commands, and `mcp_prompt` for prompts that come from an MCP server. Branch on that field if the two kinds need different handling.